Python code in a greenhouse control panel grabs the first item of Claude's response, expecting a humidity graph, and finds a list of tool descriptions instead.

The panel uses `claude-opus-5-6` with the MCP connector, the Messages API beta for calling remote Model Context Protocol (MCP) servers, under the `mcp-client-2026-11-21` header. A response can open with `mcp_tool_listing` blocks, which record the tools a server offers, so position is unreliable. Look for the tool's output by `type`:

```python
result = next(block for block in response.content if block.type == "mcp_tool_result")
```

The graph sits in that block's `content` as a base64 `image` block, and `text` blocks may appear beside it:

```json
"content": [
  {"type": "text", "text": "Humidity, last 24 hours"},
  {
    "type": "image",
    "source": {"type": "base64", "media_type": "image/png", "data": "..."}
  }
]
```

Check each inner block's `type` as well, because an image the API left out appears as text.